`organization_requires_own_api_key` and `organization_compliance_restricted` are the two values of `error.details.error_code` that mark a Claude Compliance API delete stopped by an organization's compliance settings, not by the key's scopes. Both arrive on a 403 `permission_error` from either call:

```text
DELETE /v1/compliance/apps/projects/{project_id}
DELETE /v1/compliance/apps/chats/files/{claude_file_id}
```

The first applies to a project in the new projects experience, the second to one of that project's files. The two calls phrase their messages differently, so recognize each response by its code.